Anthropic's approach to GDPR and related issues is one that the company describes as holistic. In practice, the word means that Anthropic treats data privacy and security together rather than as two separate concerns. The Anthropic Privacy Center gives this description in answer to the question "What is your approach to GDPR or related issues?", and it points readers to the Privacy Policy, the Data Processing Addendum, and Help Center articles for an explanation of how personal data is handled.